A screening lead at a small drug discovery company finds that today's assay handles too few samples, and he wonders whether this limit is permanent enough to kill the plan. In the Risk Assessment and Assumption Analysis skill of Anthropic's Bio-Research plugin, "an assay has sufficient throughput" is a Type B assumption, meaning an assumption about technical capability. Type B assumptions concern whether technology can do what's needed, and the skill stresses that they can change during the project as methods improve. That separates them from Type A assumptions about biological reality, which won't change. The skill's other Type B examples are that a specific cell type can be isolated, that sequencing will generate high-quality data, that computational analysis can distinguish signal from noise, and that gene editing will work in the system.